The MXC backend of the Anthropic Sandbox Runtime (srt), which runs commands on Windows in an MXC BaseContainer and is marked experimental, has a known limitation that affects the host machine. File I/O on the host can stall for several seconds while several sandboxed commands run at once. The backend is selected with `windows.backend: 'mxc'`.